Reviewing a drafted estimate, a toolroom estimator spots a datum that Claude inferred differently from how he would set the part up, and he wants his fix kept on record. The rfq-to-quote skill in the Claude for Manufacturing plugin handles this at Gate 3, step 8, where the estimator confirms or corrects the drafted model before hours are derived. His correction is recorded in `approval.note`. The geometry estimate, which the design step always emits as `draft`, is then re-emitted as `confirmed`, along with who confirmed it and when. Anyone reading the estimate later can find the correction in `approval.note` and see the person and time behind the confirmation. Hours for the line are derived from what he confirmed.